**What Default Attack Surface Reduction covers, and what it leaves out**

Default Attack Surface Reduction is stage 1 of the attack-surface-analysis skill in Anthropic's Claude Security plugin for Claude Code. It looks for code that an attacker can reach in a project's default configuration but that no default functionality uses. Such code is a candidate, and the remedy is a gate: a change that puts the code out of reach without altering default behavior.

The method has a stated boundary, which is the attack surface of the default configuration. The skill acknowledges that non-default but insecure configurations are also routinely exploited, and it says that gating the default surface does nothing for those.

A second boundary separates gating from mapping. Stage 1 gates what the default configuration reaches, but the reachability inventory is not its product. That job falls to stage 2, which builds a configuration-independent map of code reachable pre-authentication, 0-click (with no victim action), or before a required protocol state transition. The map includes code that is used, intended and impossible to gate.

Within its boundary, the stage is concerned with reachability and not with how bad a given bug is. In the skill's view, even a low-severity bug in experimental code underscores that such code should not be reachable without explicit enablement.

Breadth does not relax the standard of evidence. Claude is told to track every code path at the scale of the whole codebase, while every claim still needs a recorded reachability trace from a named entry point. A candidate whose trace could not be completed is unproven, so it stays out of all counts and is listed separately.